**What state does a Go SDK message thread hold on to after I abandon the stream of an automatic resume, and do I need to clean anything up before retrying?**

After an automatic resume fails or you leave its stream, the Anthropic Go SDK message thread (beta) keeps that call's container. It also keeps the call's `System` and `Tools` if that call created the thread.

The container may need cleanup. If the call started that container, clear `thread.Params.Container` before trying again. If the container has any `Skills`, set `thread.Params.Container` to just its `Skills` instead of clearing it. The call's other params and request options have to be passed again. The retry starts the call over, which means output is billed again and tools can run again.